`final_response` in the Claude Cookbook's Pydantic tool use recipe (April 12, 2024) holds the text that the chatbot returns to the user. It is computed from `response`, a Messages API result returned by `client.messages.create` in the Anthropic Python SDK. The expression scans the blocks in `response.content`, takes the text of the first block that has a `text` attribute, and yields None when no block has one.

```python
final_response = next(
    (block.text for block in response.content if hasattr(block, "text")),
    None,
)
```